**The echo of `user.define_outcome`**

`user.define_outcome`, once sent to a Claude Managed Agents (beta) session, is echoed back. The echoed event includes two fields, `outcome_id` and `processed_at`. An event such as the one below, which states a task and supplies its required `rubric`, returns with both of them.

```json
{
  "type": "user.define_outcome",
  "description": "Build a DCF model for Costco in .xlsx",
  "rubric": { "type": "file", "file_id": "file_01..." },
  "max_iterations": 5
}
```